**Glossary for the text editor tool loop on Claude Platform**

These terms describe how the text editor tool (`str_replace_based_edit_tool`) works on the Claude Messages API with a supported model such as claude-sonnet-5-5.

**Opening request.** This is the API call that begins a session. It includes the tool and a user prompt that might require examining or modifying files, for example "Can you fix the syntax error in my code?" The developer does not have to say what to open, since the model assesses what it needs to see.

**Session.** A session has six steps. After the opening request comes Claude's `view` command. The application runs it and returns results, Claude asks for a modification, the application makes the edit and returns results, and Claude closes with analysis and explanation.

**`view`.** Claude uses this command to examine a file's contents or list a directory.

**`insert`.** This command is positional: it adds text at a specific line number.

**`str_replace`.** This command is a substitution: old text goes out and new text takes its place. After examining a file or directory, claude-sonnet-5-5 might use this command or `insert`.

**`path`, `old_str`, `new_str`.** These are the three values an application extracts from a `str_replace` request: the file to modify, the text being replaced, and its replacement. `old_str` must match exactly, including whitespace and indentation.

**Returning results.** After the application has performed the replacement in the file, it tells Claude the outcome, which completes the fifth step.